An accounting assistant needs to tell users why its agent paused: a question for them, or a spending cap. The developer dumps the notification from Claude Managed Agents and sees only a type and some IDs. He fetches the session and finds no reason there either.

Managed Agents webhook payloads are thin on purpose. They don't include `stop_reason`, `outcome_evaluations` or credential secrets, so handlers fetch the resource for current state. In the Python SDK, with `event` returned by `client.beta.webhooks.unwrap()`:

```python
session = client.beta.sessions.retrieve(event.data.session_id)
```

The pause reason takes a different route, because the session object has no `stop_reason` field. On a `session.status_idled` webhook, list the session's events and read `stop_reason` on the latest `session.status_idle` event. If it is `budget_reached`, further `user.message` events return a 400, and only changing or removing the budget resumes the session.